An audit of a game-studio build agent on Claude Fable 5.2 turns up three reasons that earlier reasoning stops being accepted: a counter in the system prompt, live state in the system prompt, and rolling truncation. One very long session broke badly through truncation, and the developer wants to start there.

In a preserved-thinking migration, where each `thinking` block must match the prompt, tools and messages before it, causes are ranked by severity tier first. Reasoning lost decides the order only within a tier. A tier is a property of the cause, so one dramatic conversation doesn't change it. The counter and the live state are both Tier 1 (accidental, remove the edit), and whichever loses more reasoning ranks ahead of the other. Rolling truncation is Tier 3 (recurring), a separate group whose drops are measured before deciding. Tiers 0-2 are one-time fixes, while tiers 3-4 keep costing.